**`ant beta:agents create` with flags only**

`ant beta:agents create` defines an agent, a beta Claude API resource, and it can do so with no stdin body. `--name` takes a string, `--model` takes an object, and every `--tool` appends one entry to the tools array. The `beta:` prefix makes the `ant` CLI send the right `anthropic-beta` header.

```sh
# a research agent needs the web; otherwise set both to false
ant beta:agents create \
  --name "Research Agent" \
  --model '{id: claude-opus-5-6}' \
  --tool '{type: agent_toolset_20260401, default_config: {permission_policy: {type: auto}}, configs: [{name: web_fetch, enabled: true}, {name: web_search, enabled: true}]}' \
  --tool '{type: custom, name: search_docs, description: Search the docs, input_schema: {type: object, properties: {query: {type: string}}}}'
```